**Typing the Anthropic organization webhook endpoint for our client. Is `enabled_events` a comma-separated string? Which fields are server-set?**

`enabled_events` is an array of strings, and it is the only field that isn't a plain string. The string fields of an organization webhook endpoint (beta, Claude API Admin API) are `id`, `url`, `name`, `description`, `state`, `disabled_reason`, `created_at`, `updated_at` and `signing_secret`.

Anthropic sets three of them: `id`, which starts with `wep_`; `created_at`, the time the endpoint was created; and `updated_at`, the time it last changed. `name` and `description` are optional text for your own use.

```json
{
  "id": "wep_011CZkZDf8HnUq2mTxRbVn4s",
  "name": "Storage alerts",
  "description": "",
  "enabled_events": ["external_storage.failed", "external_storage.recovered"]
}
```

That excerpt omits the other fields. Make `signing_secret` optional in your type, because only the create and replace-secret responses include it.